**Q: We renamed our server from `tickets` to `tickets-v2` in `mcp_servers`, and I'm reviewing the pull request. Does anything else in the Claude request need to change?**

A: Yes, the toolset has to follow the rename. With the MCP connector in the Claude Messages API (beta flag `mcp-client-2025-11-20`), each `mcp_toolset` entry in `tools` names its server in `mcp_server_name`, and that value must match a `name` in `mcp_servers`.

```python
mcp_servers=[{"type": "url", "url": "https://example/sse", "name": "tickets-v2"}],
tools=[{"type": "mcp_toolset", "mcp_server_name": "tickets-v2"}],
```

While you're in the diff, count the references too. Every server listed in `mcp_servers` must be referenced by exactly one toolset, so a server can't have two of them or none. Leaving the `mcp_toolset` entry out is rejected as a validation error.